**Why does everyone say to declare every tool at the start? I'd rather leave `export_report` out of `tools` and just name it in a `tool_addition` when it's needed.**

Naming a tool isn't the same as declaring it. With mid-conversation tool changes, a Messages API beta on models such as `claude-opus-5-6`, a `tool_addition` or `tool_removal` block that references a name missing from `tools` returns a 400 error. On the Claude API, that error has `error.details.error_code` set to `tool_reference_unresolved`.

Adding the tool to `tools` later would fix the error but invalidate the prompt cache for the whole conversation. So when you change tools by reference, declare the full set up front. Give `export_report` the setting `defer_loading: true`, which withholds it until your `tool_addition` block surfaces it.